**New to this: if Claude opens a folder of notes and PDFs, what ends up in the Compliance API transcript?**

Only text makes it in. File names and text contents reach a session transcript through tool-call inputs and outputs, truncated to 10,000 bytes each by default. Raw file bytes are never returned.

Non-text content is handled differently by session type. In a local session (on a user's machine), each image, PDF, or other binary or structured block becomes a placeholder `text` block, such as `[image content not shown]`, with `truncated` set to `true`. In a remote session (in the cloud), the non-text block is omitted altogether. The text notes that Claude reads through tools are visible, while the PDF blocks aren't.